Hannah teaches piano and found a sheet-music connector in Claude's directory. Its app opens fine when she asks Claude for it, but she wants to start it with a click, and she can't find it on the **Artifacts** page or in her sidebar.

The label on the listing may explain this. One-click opening depends on global entry points, which let Claude list an MCP App on the **Artifacts** page, where people can pin it to the sidebar. When a user installs a connector from a Community listing, Claude keeps that connector's apps off both the **Artifacts** page and the sidebar, and pinned apps are hidden too. Verified directory connectors and custom connectors can have entry points. With a Community install, Hannah continues to open the app by asking Claude in a conversation.